The DBA (database administrator) agent in the CockroachDB plugin for Claude Code is what the plugin's marketplace listing recommends for autonomous deep-dive diagnostics. Two example prompts accompany the recommendation. One targets a single query: "Diagnose why this query is slow". The other targets the cluster: "Check my cluster health and recommend improvements".